`AUTHRET_JWTTOKENWRONG` is authentication code 11 in the Zoom Windows Meeting SDK. It reports that the JWT (JSON Web Token) is wrong, and the fix is to regenerate it with the correct app credentials. `AUTHRET_OVERTIME`, code 8, is a timeout, and the Zoom plugin's troubleshooting guide gives two different remedies for it. Its authentication error table says to check the network and retry, while its quick reference says that the JWT token has expired and a fresh one should be generated.